**Q: I'm building an agent and I'd love for it to text and call people. With AgentPhone, do I have to go get a phone number somewhere else first and bring it along?**

No. Through the AgentPhone connector in the Claude marketplace, an agent can buy a dedicated phone number on the fly, and so can you while working in Claude. The numbers on offer are US or Canada numbers. Once it has one, the agent can send, receive and reply to messages, and it can place voice calls. All of this happens through tool calls, which are requests to the connector's tools such as `buy_number`, `send_message` and `make_call`, and it happens with full conversation context.